# Worked Example: A Recording That Lists but Will Not Open

Suppose a developer is using the partner-built Zoom plugin for Claude (from anthropics/knowledge-work-plugins) to pull transcript content through the Zoom MCP server. The plugin's MCP error reference explains each obstacle in the sequence below.

**Listing succeeds.** A call to `recordings_list` returns recordings. In the testing that the reference reports, this tool's missing-scope error named `cloud_recording:read:list_user_recordings` or its admin/master variants. A scope is a named permission carried by the access token.

**Retrieval fails.** The developer calls `get_recording_resource` and it fails on scope. Testing showed that the missing-scope error for this tool named a different permission, `cloud_recording:read:content`. When search or listing works and transcript-capable retrieval does not, the likely cause is a token that holds list scope without content scope. The developer adds `cloud_recording:read:content` and mints a new token.

**The direct fetch returns `401`.** Now the tool returns a resource URL, but requesting that URL is refused. The likely explanation is that the follow-up fetch went out without the bearer token, the access token presented on the request. Sending the same bearer token on the direct request is the listed fix.

**A later call is rejected.** Some time afterward, a tool call returns `-32001` with the message `Invalid access token`. The reference attributes this message to a token that is expired, revoked, malformed, or missing required scopes. The developer refreshes the token and checks the MCP-specific scopes once more before retrying.